Before approving a project to collect Zoom call-quality data, a platform engineer needs to estimate how much traffic will arrive, in what form, and how long there is to look back if her receiver goes down over a weekend.

The QSS monitoring use case in the partner-built Zoom plugin for Claude gives the delivery details for Zoom QSS (Quality of Service Subscription). The data is delivered as webhook events. The frequency is about one event per minute per participant, so volume grows with the number of people on calls: a 100-person meeting would produce roughly 100 events each minute. Retention is 7 days via the Webhook Logs API, which sets the engineer's window for looking back. The products covered are Meetings, Webinars and Phone.